The infrastructure wiki at Rafael's startup lists eleven tunnels for MCP connections, and he is sure some were retired months ago. His workaround has been to message each team and ask which entries are still in use.

Anthropic's Compliance API can show which ones were shelved. Its activity feed records a `tunnel_archived` activity when an MCP tunnel is archived, and the activity identifies the tunnel by `tunnel_id`.

```
GET /v1/compliance/activities?activity_types[]=tunnel_archived
```

Rafael collects the `tunnel_id` values from the results and marks the matching wiki rows as archived. The feed covers the authenticated tenant, which is the caller's parent organization or, for an organization with no parent, the organization itself. It is paginated, so he continues until `has_more` is `false`, even when a page holds fewer than `limit` activities.